To find out whether a Windows machine lets sandboxed commands reach local servers, look for a `loopback_notice`, which appears only when loopback is open, and read the `wfp.allow_loopback` value that states the installed mode. Both come from `srt-win status` in Anthropic Sandbox Runtime (srt), whose Windows support is in alpha. An open loopback is also flagged in the warnings of srt's fence probe and dependency check (`WINDOWS_ALLOW_LOOPBACK_EFFECT`).